Notability's analysis of Notability Learn, its Claude-based study layer, found that students who use it, by viewing summaries and answering questions, stay with the app longer. They spend 90% more time in Notability, and their quiz accuracy rises the more they study with Learn. Senior Engineer Matt Todd added a caveat: "Students who reach for Learn are already more motivated than the average note-opener."